AI-powered artifacts, the interactive apps that Claude builds from a user's description, were announced by Anthropic on June 25, 2025, and availability widened the following month. An update to the announcement dated July 21, 2025 noted availability on the iOS and Android apps. A further update dated July 31, 2025 noted availability on Team and Enterprise plans.